Elias manages training at a consultancy in Anthropic's partner program. His company's email domain was allowlisted for partner access on Skilljar, and hearing that anthropic.skilljar.com closes in early December, he prepares to tell staff that their partner access now lives on Claude Academy. That would be wrong: the allowlisting is not automatically enabled on Claude Academy. Companies in the partner program should keep using the partner training site, anthropic-partners.skilljar.com. It is a different site from anthropic.skilljar.com, and the closure doesn't affect it, so Elias points his team to the partner address they already use.